# Worked example: reading a Confluence page and rating the result

The enterprise-search skill in Anthropic's claude-tag-plugins repository talks to the Glean Client REST API, where every call is a `POST` with a JSON body. Suppose an agent has searched for "vacation policy" with its filter limited to `confluence` and `gdrive`. Those two values are datasource names, the lowercase app names that identify a source system: `confluence` is Atlassian Confluence and `gdrive` is Google Drive. The skill's API reference also lists `slack`, `jira`, `github`, `gmail`, `salesforce`, `notion`, `linear` and `asana` as common values.

One hit has the document ID `12345`. To read the whole text, the agent requests that ID and asks for `DOCUMENT_CONTENT`:

```bash
curl -sS "${GLEAN_BASE_URL}/rest/api/v1/getdocuments" \
  -H "Authorization: Bearer ${GLEAN_API_TOKEN}" \
  -H "Content-Type: application/json" \
  -d '{"documentSpecs": [{"id": "12345"}], "includeFields": ["DOCUMENT_CONTENT"]}' \
 | jq -r '.documents["12345"] |
      if .error then "ERROR: \(.error)"
      else .content.fullTextList | join("\n")
      end'
```

The jq filter picks the entry keyed by the requested ID. When that entry has `.error` set, the output is `ERROR:` followed by the message. Otherwise the segments in `content.fullTextList` are joined with newlines into one text.

After reading, the agent can tell the ranker how the result turned out through `/rest/api/v1/feedback`. If it read the page and relied on it, the result was useful, and the skill expresses that with `UPVOTE`, `CLICK` or `VIEW`. If it opened or considered the page and then rejected it, the matching events are `DOWNVOTE` and `DISMISS`.